**The `/plugin` Errors tab after a `command` source changes**

The Errors tab under `/plugin` in Claude Code gains an entry when a marketplace changes the `command` or `mode` of a plugin's `command` source and the user's copy of the marketplace has picked up that change. The entry displays the new command along with the `claude plugin update` command to run. The user runs that update in a terminal, where Claude Code shows the new command and asks them to accept it.